`ANTHROPIC_WEBHOOK_SIGNING_KEY` is the environment variable that the Anthropic Python client reads so that `client.beta.webhooks.unwrap()` can verify deliveries. In a webhook-driven worker for a Claude Managed Agents self-hosted sandbox, it sits beside two other variables: `ANTHROPIC_ENVIRONMENT_KEY`, passed as `auth_token`, and `ANTHROPIC_ENVIRONMENT_ID`, which identifies the environment. The setup code never passes the signing key as an argument.

```python
import os
import anthropic

environment_key = os.environ["ANTHROPIC_ENVIRONMENT_KEY"]
environment_id = os.environ["ANTHROPIC_ENVIRONMENT_ID"]
client = anthropic.AsyncAnthropic(auth_token=environment_key)
```